**Validate tool calls** is the Inference hooks setting that, together with **Check prompts and tool calls**, activates the `tool_call` event for a Claude Enterprise organization. Whenever a response from Claude contains tool calls, the event fires before any of them runs, and the organization's AI security server allows or denies. Verdicts aren't issued call by call: a single one covers all the tool calls in that response.